**"type(scope): brief description" and the pairs before it**

"type(scope): brief description, then detailed explanation" is the style rule that closes a sample commit-message Agent Skill on Claude Platform. Three input/output pairs come ahead of it, each turning a plain change description into a formatted message. The second pair reads:

````markdown
**Example 2:**
Input: Fixed bug where dates displayed incorrectly in reports
Output:
```
fix(reports): correct date formatting in timezone conversion

Use UTC timestamps consistently across report generation
```
````

Here `fix` is the type and `reports` is the scope.